A team that wanted traceable identities and scoped access for its agents on Claude Managed Agents had to request access as of December 8, 2026, because the capability was in private beta there, for hosted and self-hosted deployments alike. Claude Tag users could start from the docs, since the same capability was in public beta in that product. The capability in both cases is support for Workload Authorization Grant (WAG), an open standard built on OAuth.